A developer at an agricultural sensor company has things running everywhere: a prototype on her laptop, a few servers, a Kubernetes cluster, and a fleet of field devices. She wants to know whether one Claude add-on can handle all of them, and whether it can open a connection from her own computer while she codes.

The ngrok plugin covers that range. Its Claude marketplace listing says it "works with endpoints on your laptop, servers, Kubernetes and device fleets," which matches each place her services run. Starting tunnels comes with a condition: the listing states that "in Claude Code it can also start tunnels from your machine." So for exposing the laptop prototype through a tunnel started from her own computer, Claude Code is the environment the listing names.